**When the status line shows "�" or "?" on Windows**

Non-ASCII characters such as `■` can appear as "�" or "?" in the status line of Claude Desktop on third-party (3P) if the Windows script behind it prints in the wrong encoding. The fix depends on the file type. Batch scripts (`.cmd`, `.bat`) are saved without a BOM and need `chcp 65001 >nul` immediately after `@echo off`. PowerShell scripts (`.ps1`) are saved with a BOM and must open with the statement below. Both file types are saved as UTF-8, the encoding the output requires.

```powershell
[Console]::OutputEncoding = New-Object Text.UTF8Encoding $false
```